Which platform lets a Mythos model pause over each star-catalog result before querying again? An amateur-astronomy app's developer needs the answer before choosing where to host an observation planner.

Reasoning between tool calls is interleaved thinking, and its Mythos coverage in the Messages API changes from one platform to another:

| Platform | Mythos models with available status |
| --- | --- |
| Claude API | Claude Mythos 5.2, 5.1, 5 and Claude Mythos Preview |
| Claude Models on Google Cloud (Anthropic managed) | Claude Mythos 5.2, 5.1 and 5 |
| Amazon Bedrock (bedrock-runtime) | Claude Mythos 5.2 and 5.1 |
| Amazon Bedrock | Claude Mythos 5.1 and 5 |
| Claude Platform on AWS | None |

Claude Mythos 5.1 has the widest reach, appearing on four of these five platforms. Claude Mythos Preview appears only on the Claude API.